**Q: Some of my MCP servers in Claude Code have names like `plugin:something:server`. How do I trace them back to the plugin that supplies them?**

Check the JSON plugin listing:

```bash
claude plugin list --json
```

When a marketplace-installed plugin has MCP (Model Context Protocol) servers, its object includes `mcpServers`, which holds the server definitions. Those servers are named in the pattern `plugin:<plugin-name>:<server-name>`.

On Claude Code v2.1.335 or later, the same object also has `mcpServerNamespace`, a string giving the `<plugin-name>` part of each of those names. It is present together with `mcpServers`. Match the middle segment of your server's name against `mcpServerNamespace` to find the plugin.